**My workflow needs a spreadsheet, a slide deck and our in-house formatting rules. Do I need three separate Claude requests, one per Skill?**

No. One Messages API request can load several Agent Skills (folders of instructions, scripts and resources that extend Claude). Put them all in the `container.skills` array. Anthropic's pre-built Skills and custom Skills you uploaded can share that list, distinguished by `type`. Skills run through the code execution tool, so include it. This Python example uses `claude-opus-5-6`:

```python
client = anthropic.Anthropic()

response = client.messages.create(
    model="claude-opus-5-6",
    max_tokens=4096,
    container={
        "skills": [
            {"type": "anthropic", "skill_id": "xlsx", "version": "latest"},
            {"type": "anthropic", "skill_id": "pptx", "version": "latest"},
            {
                "type": "custom",
                "skill_id": "skill_01AbCdEfGhIjKlMnOpQrStUv",
                "version": "latest",
            },
        ]
    },
    messages=[
        {"role": "user", "content": "Turn last quarter's sales figures into slides"}
    ],
    tools=[{"type": "code_execution_20250825", "name": "code_execution"}],
)
```